**A quest in my RPG Maker MV game never advances, and I've been clicking through events for an hour. I figured RPG Maker Helper could only follow switches, so it wouldn't help with a quest. Is that so?**

No, it follows more than switches. The `/trace` command in the RPG Maker Helper plugin by oasis-b traces a switch, variable, item or quest through the whole RPG Maker game and finds why something does not happen. A stalled quest is one of the four things it can trace, and the search spans the entire game rather than one map. The plugin is listed in the Claude marketplace, works with MV and MZ projects, and is read only.